Version numbers belong alongside names when a trial protocol lists its planned data standards, formats and terminologies for the collection, tabulation and analysis of study data. Three references are offered for that list: the Study Data Technical Conformance Guide, the FDA guidance on human pharmaceutical product applications and related submissions using the eCTD specifications, and the FDA guidance titled "Providing Regulatory Submissions in Electronic Format — Standardized Study Data". The instruction and the references come from "Data Collection and Management Responsibilities" in the NIH/FDA protocol template used by the clinical-trial-protocol skill in Anthropic's anthropics/healthcare repository.